**I'm writing an allowlist so our service turns on background compaction only for models that support it. We call the Claude API directly. What goes in it?**

Background compaction builds a summary while the conversation keeps going. On the Claude API, its beta (header `compact-2026-09-04`) covers 18 models:

| Family | Supported |
| --- | --- |
| Claude Fable | 5.2, 5.1, 5 |
| Claude Mythos | 5.2, 5.1, 5, Preview |
| Claude Opus | 5.6, 5.5, 5, 4.8, 4.7, 4.6 |
| Claude Sonnet | 5.6, 5.5, 5, 4.6 |
| Claude Haiku | 5.5 |

Tie that allowlist to the Claude API rather than reusing it across platforms. Claude Mythos Preview appears for this feature on the Claude API alone, and the lists for Amazon Bedrock, Google Cloud, Microsoft Foundry and Claude Platform on AWS are all shorter.